Where an organization requires a sensitivity label check and the Outlook client is unable to run it, Claude for Outlook cannot be used on that email until the user updates Outlook or moves to Outlook on the web. Selecting Try again changes nothing, and "Continue without mailbox access" is not offered. The user recognizes this case by the message "This Outlook client doesn't support Microsoft Graph sign-in" on a screen titled "Can't check this email's label".